A podcast network's developer finds the state folder for the ad-scheduling assistant's connection gone, and the only backup is long out of date.

A Claude Enterprise MCP tunnel on Docker Compose can have its `data/` directory rebuilt without a current backup. From the deployment directory, create it first:

```bash
sudo install -d -m 0700 -o 65532 -g 65532 data
```

Next, store the connect token again, but don't start the stack. Put the certificates back in the way that fits the host and the certificate option. Once setup passes, or once the certificate copy is done, create both containers again. Skip that step if switching to a certificate authority (CA) that setup added already did it. Finally, if the stored connect token is a new one, have an Owner revoke the old token.

For a research preview tunnel, the procedure requires release 3.0.0 or later.